# Decision guide: running a Claude Agent SDK agent with nobody to answer prompts

The `canUseTool` callback is the last step of permission evaluation in the Claude Agent SDK, and it decides any tool call that earlier steps left unresolved. When an agent runs unattended, two settings keep that final step from prompting.

**Choose `dontAsk` mode when unresolved calls should be denied.** At the permission mode step, `dontAsk` passes the call on to the allow rules, as `default` does. If nothing approves the call, Claude Code skips the callback step and denies the tool. An installed mod, which a plugin can contain, can still approve some such calls.

The mode turns each prompt into a denial, which affects tools that otherwise go to the callback even when an allow rule matches:

- `AskUserQuestion` is denied.
- MCP tools whose server sets `_meta["anthropic/requiresUserInteraction"]` are denied. The annotation requires Claude Code v2.1.199 or later.
- claude.ai connector tools that your organization has set to `ask` are denied. Outside `dontAsk`, even in `bypassPermissions` mode, every such call reaches the callback with the reason `Your organization requires approval for this tool`.

**Choose `permissionPrompts: 'none'` when a hook should get the decision.** This option belongs to the TypeScript SDK and requires Claude Code v2.1.259 or later.

```typescript
permissionPrompts: 'none'
```

Your callback isn't called at the final step. A `PermissionRequest` hook still has a chance to decide, and Claude Code denies the call if the hook doesn't.

**Other modes serve other purposes.** The `acceptEdits` mode approves a defined set of file operations. In `plan` mode, some calls reach the callback while others can go to auto mode's classifier.